`response.content[0]` is not a reliable place to find the answer text in a Claude API response, because the content list can start with a thinking block. The Claude Cookbook's notebook on synthetic test data, which calls `claude-sonnet-5-5` through the Anthropic Python SDK, filters on each block's `type` and takes the first block whose type is `"text"`.

```python
message = next(block.text for block in response.content if block.type == "text")
```